**Comparing a todo list before and after an update (Python Agent SDK)**

To see how a todo list changed, compare the `oldTodos` and `newTodos` keys that the `TodoWrite` tool returns in the Claude Agent SDK for Python. Each item holds `content` (the description), `status` (`"pending"`, `"in_progress"` or `"completed"`) and `activeForm` (the description's active form), matching the items of the `todos` input.

```python
# output is the TodoWrite output dict
for todo in output["newTodos"]:
    print(todo["content"], todo["status"], todo["activeForm"])
```

The tool replaces the Task tools under `CLAUDE_CODE_ENABLE_TASKS=0`. In Claude Code v2.1.268 and later, models other than Claude Opus 4.7, Claude Sonnet 4.6, Claude Haiku 4.5 and earlier ones require opting in.